Perspective AI is a connector in the Claude marketplace. Its stated aim is to find out why customers subscribe, stay or cancel. With the connector added, Claude can design AI-moderated interviews with a company's customers and field them. After the conversations come in, Claude can read the themes that emerge across them as well as the transcripts that sit behind those themes.